**The `compaction` field**

The `compaction` field, set to `{ "type": "summarize" }`, makes a Claude Messages API request a compaction request. In keep-tail compaction (beta), which preserves recent turns verbatim, the field travels with only the older messages. With the Python SDK, where `older` is the part of the history before the cut:

```python
summary = client.beta.messages.create(
    model="claude-opus-5-6",
    max_tokens=16000,
    betas=["compact-2026-09-04"],
    messages=older,
    compaction={"type": "summarize"},
)
```

The `compact-2026-09-04` beta header is needed here and again on the request that continues after the returned block.